**First attach request: what it ties to your organization**

The first attach request that succeeds in the Admin API ties four things to one Anthropic organization: the Amazon S3 bucket, its name, its KMS key, and its IAM roles. Selecting the bucket for a workspace in the Claude Console likewise ties the bucket to the organization you're in. Treat either tie as permanent. This holds for customer-owned storage under Enterprise Frontier Safeguards (beta), so confirm beforehand that your Console session, key, or token belongs to the organization whose workspaces will use the bucket.